**`waitForUserActivation` in the Zoom plugin**

`waitForUserActivation` is the polling example in the user-and-meeting use case of the Zoom plugin (`partner-built/zoom-plugin` in Anthropic's knowledge-work-plugins repository). It fetches a Zoom user every 5 seconds by default and returns the user as soon as `user.status === 'active'`. If the default 5-minute maximum passes without activation, it throws an error. The loop, with its logging lines omitted, relies on a `getUser` helper that reads the user from Zoom's API:

```javascript
async function waitForUserActivation(userId, accessToken, maxWaitMs = 300000, pollIntervalMs = 5000) {
  const startTime = Date.now();
  while (Date.now() - startTime < maxWaitMs) {
    const user = await getUser(userId, accessToken);
    if (user.status === 'active') {
      return user;
    }
    await new Promise(resolve => setTimeout(resolve, pollIntervalMs));
  }
  throw new Error(`User ${userId} did not activate within ${maxWaitMs}ms`);
}
```